**Q: Does listing `~/projects` in `allowRead` confine Claude Code's sandbox to reading just that folder?**

Not by itself. In Claude Code sandbox settings, an `allowRead` entry only re-allows a path that would otherwise be denied, for instance by a managed `denyRead` or by the list of credentials hidden by default. It doesn't deny anything else. To carve out one folder, deny the wider location and then re-allow the part you want:

```json
{
  "sandbox": {
    "filesystem": {
      "allowManagedReadPathsOnly": true,
      "denyRead": ["~/"],
      "allowRead": ["~/projects"]
    }
  }
}
```

In this managed settings example, `denyRead` covers the home directory and `allowRead` opens `~/projects` again.